An organization on Claude Platform may have several workspaces, some of them on **Legacy ZDR** (Zero Data Retention), and want to move just one to customer-owned storage with its own review of Safety Cases. That is possible, and the remaining workspaces stay exactly as they were. The unit of activation is the individual workspace, not the organization, for the beta offering called Enterprise Frontier Safeguards (EFS).